Claude Slides supports editing by hand the way you would in PowerPoint or Keynote. Click an item to select it, double-click text to retype it, and drag to move or resize. The toolbar adds text, images, tables and shapes to a slide. Properties shows the settings for whatever you've selected, such as its font and color.